While porting a library's reading-suggestion chat from JavaScript to TypeScript, a developer declares the list of past turns as `any[]` just to quiet the compiler. A misspelled `role` would now slip through unnoticed.

The Claude API TypeScript SDK (`@anthropic-ai/sdk`) supplies the proper annotation: `Anthropic.MessageParam[]`. Each element is one turn, with a `role` and its `content`. The array holds the conversation so far and goes to `client.messages.create` in full, since the API is stateless and needs the whole history on each request unless a message thread is used.

```typescript
const messages: Anthropic.MessageParam[] = [
  { role: "user", content: "My name is Alice." },
  { role: "assistant", content: "Hello Alice! Nice to meet you." },
  { role: "user", content: "What's my name?" },
];

const response = await client.messages.create({
  model: "claude-opus-5-6",
  max_tokens: 16000,
  messages,
});
```

Here the last question can be answered because the first turn, which gives the name, travels in the same request.